# Choosing a tool entry type for a Claude Managed Agents agent

The `tools` array of `POST /v1/agents` (beta, header value `managed-agents-2026-04-01` in `anthropic-beta`) accepts three kinds of entries. Where the tool comes from decides which one fits.

**The tool is built in.** For bash, edit, read, write, glob, grep, web_fetch or web_search, use `type: "agent_toolset_20260401"`. One `default_config` governs the whole set: `enabled` is true unless you say otherwise, and `permission_policy` sets whether calls are approved automatically or wait for confirmation.

**The tool lives on an MCP (Model Context Protocol) server.** Use `type: "mcp_toolset"`. The required `mcp_server_name`, 1 to 255 characters, has to match the name of a server in the agent's `mcp_servers` array. An optional `default_config` covers all of that server's tools with `enabled` (default true) and `permission_policy`. Exceptions go in the optional `configs` array, where each item gives an MCP tool's `name` (1 to 128 characters) and `enabled` or `permission_policy` values that take precedence over the default.

**Your own program executes the tool.** Use `type: "custom"`. The API client runs a custom tool, not the agent. Each call arrives at the client as an `agent.custom_tool_use` event, which says what the client does next. Four fields are required:

- `type`, set to `"custom"`
- `name`, unique and matching `^[a-zA-Z0-9_-]{1,128}$`
- `description`, non-empty, which the agent sees when deciding whether to use the tool
- `input_schema`, a JSON Schema of `type: "object"` whose `properties` and `required` are optional

This `tools` value uses the last two kinds and assumes an MCP server named `tracker`:

```json
[
  {"type": "mcp_toolset", "mcp_server_name": "tracker"},
  {
    "type": "custom",
    "name": "get_build_status",
    "description": "Returns the status of the latest build.",
    "input_schema": {"type": "object"}
  }
]
```